To see the ID and processing status of every batch submitted to the Claude Message Batches API, one loop in Python is enough. Each item that the loop yields is a batch object with `id` and `processing_status` attributes, and the Anthropic Python SDK fetches further pages as the iteration continues. The method to loop over is `client.messages.batches.list`:

```python
import anthropic

client = anthropic.Anthropic()

for batch in client.messages.batches.list(limit=20):
    print(batch.id, batch.processing_status)
```